**Our app swaps the system prompt when a chat moves from sales to support. Any trap when doing that with message threads and thinking?**

Yes. A Messages API message thread (beta) can't change `system` or `tools`, so you send the full conversation in a new create request. On Claude Fable 5.2 and 5.1, Claude Mythos 5.2 and 5.1, Claude Opus 5.6 and 5.5, Claude Sonnet 5.6 and 5.5, and Claude Haiku 5.5, that change invalidates earlier `thinking` and `redacted_thinking` blocks, and the request can return a 400. Leave all of them out, as in this Python filter over your saved message dictionaries:

```python
def drop_thinking(history):
    for message in history:
        if isinstance(message["content"], list):
            message["content"] = [
                block for block in message["content"]
                if block["type"] not in ("thinking", "redacted_thinking")
            ]
    return history
```

These models then answer without that earlier reasoning.